**`/events/stream` and `/events`: two read paths for a session**

`/events/stream` and `/events` are the two path endings under `https://api.anthropic.com/v1/sessions/$SESSION_ID` for reading events in Claude Managed Agents over raw HTTP. The first is an SSE (server-sent events) stream, opened with `curl -N`. The second answers a GET and is used for polling. `HEADERS` is a bash array holding `Content-Type`, `x-api-key`, `anthropic-version: 2026-10-21` and the beta header `anthropic-beta: managed-agents-2026-04-01`.

```bash
# SSE stream
curl -N https://api.anthropic.com/v1/sessions/$SESSION_ID/events/stream "${HEADERS[@]}"

# Polling
curl https://api.anthropic.com/v1/sessions/$SESSION_ID/events "${HEADERS[@]}"
```